How do you get your record out of a Claude response in C# once structured outputs have shaped the reply to a schema? Look in `response.Content`, the list of content blocks. With the Claude C# SDK, project each block to its parsed value, filter with `OfType<T>()`, and use `FirstOrDefault()` with an `is { }` pattern so the body runs only when a value was found. The per-block method that supplies the value is `Parsed()`.

```csharp
// response came from client.Messages.Create<Ticket>(...)
if (response.Content.Select(block => block.Parsed()).OfType<Ticket>().FirstOrDefault() is { } ticket)
{
    Console.WriteLine(ticket);
}
```